`anthropic_access` and `cmek_preserve` are the only activity types on the Compliance API's `GET /v1/compliance/activities` that can carry `transparency_log_leaf_index`. The field is an integer, present whenever the event has a leaf, meaning an entry in the Access Transparency transparency log (beta). For an event without a leaf the key is absent rather than `null`. A robust verifier still handles an absent key and a `null` value the same way.